**Can I feed the `ant` CLI a key straight from my secret manager?**

*I'm new to Anthropic's command-line tool and would rather not export the key as a variable.*

Yes. Pipe the secret into `ant` and add `--api-key-stdin`, which is one of the replacements for the `--api-key` flag that version 2.0.0 removed:

```bash
op read op://vault/anthropic/api-key | ant --api-key-stdin models list
```

If your credential is an authentication token, `--auth-token-stdin` is the counterpart. One limit applies to both flags: each consumes everything on standard input. You can't also pipe a request body into the same command, so supply the body through flags whenever you use either one.